Between deliveries, a courier stands on a busy street and talks with Claude on the phone, but traffic and passing conversations make it hard for Claude to pick out the courier's voice. Cupping a hand around the microphone is an awkward workaround. Claude's voice mode has two ways to talk, and the default one, hands-free mode, listens continuously and works best in quiet places. The courier should switch to the other one, push-to-talk mode. In push-to-talk, the speaker holds a button while talking and releases it when done, which gives the speaker control over when Claude listens. That makes it more reliable on busy streets, in crowded rooms, and when other people are talking nearby. It is also the mode to pick whenever Claude has trouble separating a voice from background sounds.